**Q: Java SDK here. The overrides on my Claude fallback entry work in our non-streaming tests and vanish in production, where we stream. Bug?**

That is how the Java SDK treats streams. With client-side fallback, the beta middleware that retries a refused request on your listed models, each entry in the list can carry settings for its model. In a stream, the Java SDK takes only two of them from the entry: `model` and `speed`. The rest are ignored. The TypeScript, C# and Ruby SDKs have the same limit.

To get another setting applied, either put the value on the request itself or turn streaming off for that request. Since production streams, test with streaming too, so that an ignored setting shows up before release.